Oluwaseun leads a support team whose members all use AI separately. He suspects they keep asking the same things but has no evidence. Claude Academy's course "Building effective human-agent teams" offers an exercise for spotting the repeats caused by this pattern, known as single-player AI. He lists three questions his team asks most weeks, pastes them into this prompt, and keeps the answer for the course's last lesson:

```
I lead a team of [number] people and today we each use AI on our own. Here are three questions that come up on our team most weeks: [paste your list].

For each one, ask me who else on the team probably asks it too, then describe what goes wrong when our answers differ. Finally, say what would change if one shared AI agent like you answered it once where everyone could see it. Keep it to a short table.
```